**Q: Claude Code says a model is "restricted by your organization's settings." I figured that only affects the picker, so can I just pass `--model` or set `ANTHROPIC_MODEL`?**

No, the restriction covers those routes too. Claude Code 2.1.187 (June 23, 2026) added org-configured model restrictions to four places: the model picker, the `--model` flag, the `/model` command and the `ANTHROPIC_MODEL` environment variable. Selecting a restricted model produces the "restricted by your organization's settings" message that you saw.

Switching from the picker to the flag or the variable therefore doesn't get around it. The restriction comes from your organization's configuration, so your options are to choose a model that isn't restricted or to raise it with whoever manages those settings.